The `client.Messages.Batches` service in the Anthropic Go SDK wraps the Claude Message Batches API. Its methods that act on a batch ID take a params struct after that ID, and the struct is required even when it has nothing in it. Fetching a batch with `Get` shows the shape:

```go
batch, err := client.Messages.Batches.Get(ctx, id, anthropic.MessageBatchGetParams{})
```